An answer that arrives with no visible reasoning is not evidence that thinking was off. When OpenAI SDK code calls Claude Mythos Preview or any Claude 5 or later model, thinking is already active and the request needs no `thinking` field. What the caller receives through Anthropic's OpenAI SDK compatibility layer simply never contains that thinking. A developer who needs to see it should move to the native Claude API, which can return summarized thinking.